**Who reads the reason my PreToolUse hook gives?**

*I fill in `permissionDecisionReason` in my Claude Code hook, and sometimes it appears nowhere. Does it go to me or to Claude?*

The audience depends on the `permissionDecision` that it accompanies. With `"deny"`, Claude is shown the reason. With `"ask"`, it can be displayed to the user in the permission prompt; if Claude Code denies the call in a non-interactive `-p` run where nobody can answer that prompt, Claude reads it instead. With `"allow"` and `"defer"`, the text goes only to the debug log, which probably explains the cases where it seemed to vanish. To tell Claude something on an allowed call, use `additionalContext`, a string added to Claude's context alongside the tool result.